**Where do I see which model a Bedrock thread's agent uses?**

*Which field tells me the model for a Managed Agents thread on Bedrock? Is it a plain string?*

Look at `agent.model`, which is an object in the documented sample, with the model name in its `id` field. The example response of the Get Session Thread (Amazon Bedrock) endpoint, in the Claude API's beta Managed Agents interface, shows it this way:

```json
"model": {
  "id": "us.anthropic.claude-sonnet-5-5",
  "effort": {
    "type": "low"
  },
  "inference_geo": "inference_geo",
  "speed": "standard"
}
```

So read `agent.model.id` for the model identifier. Next to it are `effort`, an object whose `type` is `"low"` here, `inference_geo`, and `speed`, which is `"standard"` in this sample.